A Claude API external key registered with no user profile (the record representing one of your customers) stays unbound, since a profile cannot be added later. Such a key is limited to Workspaces without a user profile and can't be attached to any Workspace that has one. That is appropriate for the organization's own key alone; a customer's key must never be created this way. The outcome follows from leaving `user_profile_id` out of `POST /v1/organizations/external_keys`.